**One of my users is in two groups on Claude Enterprise. Which permissions win, and do spend limits combine the same way?**

For permissions, neither group wins over the other. Roles in Claude Enterprise role-based access controls are additive, so a user in several groups gets the union of all their permissions. Spend limits follow a different rule. When a user belongs to more than one group that has a limit, a single org-wide setting picks whether the higher or the lower group limit applies. That setting is "Member limit from groups," found under Spending defaults in Organization settings > Usage.